A product manager at an online fitness studio has two requests on her list. Instructors want a screen that updates as members join and leave busy Zoom classes, and the office wants attendance records processed on the server. She asks which delivery method suits each.

The Zoom plugin's guide "Retrieve Meeting Details and Subscribe to Events" (anthropics/knowledge-work-plugins) says Zoom WebSockets are best for real-time dashboards and high-frequency events, while webhooks are best for standard backend processing. WebSockets deliver events over a persistent connection with lower latency, and webhooks send a new HTTP request per event with simpler setup.

The instructors' screen therefore matches Pattern 2 (`zoom-rest-api` → `zoom-websockets`). The office job matches Pattern 1 (`zoom-rest-api` → `webhooks`), whose listed uses include attendance tracking and post-meeting workflows. Both subscriptions are account-level, so each handler filters events by meeting ID.